The configuration of the legal-clinic plugin, from Anthropic's claude-for-legal repository, is a plain text file that can be read and edited directly:

```
~/.claude/plugins/config/claude-for-legal/legal-clinic/CLAUDE.md
```

A quick change can be made in the file itself. The setup skill also has options for revisiting it:

```
/legal-clinic:cold-start-interview --redo
/cold-start-interview --redo <section>
/legal-clinic:cold-start-interview --check-integrations
```

The first repeats the full interview, the second re-interviews one part, and the third re-checks what is connected.